Porting is under way at a ski-resort concierge platform: the customer-approval service is moving from PHP to C#, and the field names copied across don't match what the new SDK expects.

Claude Platform's SDKs spell two names differently by language. One marks a user profile as eligible for Enterprise Frontier Safeguards (EFS), and the other reports the profile's status.

| Base name | Java, PHP | C#, Go |
| --- | --- | --- |
| `policy_attestations` | `policyAttestations` | `PolicyAttestations` |

The status field `programs.efs.status` is `Programs.Efs.Status` in C# and Go.

In the C# version, `policyAttestations` therefore becomes `PolicyAttestations`, and status checks read `Programs.Efs.Status`. To create and mark a profile in one request, the service calls the beta create method and passes the `platform-efs-attestation-2026-11-05` beta. Customers on zero data retention (ZDR) use these same names, because ZDR shares the EFS mark.